**Claude Sonnet 5.5: lifecycle and core specifications**

Claude Sonnet 5.5 is a model in Anthropic's Sonnet line, released on September 28, 2026. Its lifecycle status is Active (legacy). Requests to it still work, but it is no longer the newest Sonnet. That position belongs to Claude Sonnet 5.6, and Anthropic suggests that developers consider migrating. Retirement of Claude Sonnet 5.5 will come not sooner than September 28, 2027, one year after its release.

The model accepts text and images and answers in text. Its context window holds 1M tokens, and a synchronous Messages API request can generate up to 128K output tokens. Two dates describe what it knows. The reliable knowledge cutoff, the date through which knowledge is most extensive and reliable, is June 2026. The training data cutoff is also June 2026.

A token count is easier to plan with once it is converted to text. On the current Claude tokenizer, which arrived with Claude Opus 4.7, 1M tokens corresponds to roughly 555k words or 2.5M Unicode characters. Models that came before Claude Opus 4.7 fit about 750k words in the same 1M tokens, so a words-per-token estimate carried over from one of them overstates how much text fits on the current tokenizer.

Applications do not have to hard-code limits such as these. The Models API returns a Claude model's limits and capabilities programmatically, and it covers Claude Sonnet 5.5.